**Q: My engineers are experienced and skeptical by nature. Surely Anthropic's On-Call Kit treats people blindly accepting Claude's diagnoses as a rare edge case?**

It takes the opposite view. The kit's `eval/replay.md` says acceptance without verification is "the default human behavior in front of a confident, well-formatted diagnosis." For that reason the kit tracks a rubber-stamp fraction: of the week's diagnoses, how many a human acted on with no recorded verification step, such as a clicked evidence link, pushback or an independent check noted in-thread. The file calls this number "the only early warning that the team has stopped cross-examining."